Marisa maintains a small logistics company's internal web app. She uses Claude Code in her terminal every day, but it seems limited to the files in her repository. The shipment database, the team's ticket system and a carrier's API all sit outside its reach, and she wonders whether she has to write custom glue for each one.

Claude Code reaches systems like these through the Model Context Protocol (MCP), an open source standard for AI-tool integrations. An MCP server is the piece that gives Claude Code access to a person's tools, databases and APIs, and hundreds of external tools and data sources can be connected this way. Marisa adds one server per system with the `claude mcp add` command. A cloud service is added over HTTP:

```bash
claude mcp add --transport http <name> <url>
```

She should confirm that she trusts each server first, because servers that fetch external content can expose her to prompt injection risk.